**`forceLoginOrgUUID` overrides `allowedAdminConsoleOrgUUIDs`**

`forceLoginOrgUUID` and `allowedAdminConsoleOrgUUIDs` are two managed settings that name an organization so that Claude Code follows its Enterprise Admin Console. They don't work together. While `forceLoginOrgUUID` is set, Claude Code ignores `allowedAdminConsoleOrgUUIDs`. An admin who adopts `allowedAdminConsoleOrgUUIDs` (Claude Code 2.1.336 or later) because developers need an API key has to remove `forceLoginOrgUUID` from the computer's managed settings.